A project manager is about to budget lab work for thirty designed proteins and asks whether they are thirty different ideas, and whether any merely repeats a protein the team supplied.

The guide to Binder Gauntlet, a skill in Anthropic's anthropics/life-sciences repository for de novo miniprotein binder design, addresses both points. A good panel is structurally varied, and the report says how Claude measured that variety. In the guide's words, "Thirty sequences on one backbone are one bet, not thirty."

A good panel also contains no copies. No design shares long stretches of sequence with the target, its natural partners or any binder in the structures or controls that the user supplied, and the report says how Claude checked this. That check covers only those proteins. A wider novelty search, against public databases and the team's own collections, is left as a hand check.